A language school sends its teachers a friendly, translated message whenever their ask for more Claude budget is decided. The developer wants that message to be the only one, whether the answer is yes or no.

The Spend Limits API, offered to Claude Enterprise organizations only, has an option for this. By default, Anthropic emails the member when their spend limit increase request is approved or denied. Passing `suppress_notification: true` stops that email, and it works on both calls:

```text
POST /v1/organizations/spend_limit_increase_requests/{id}/approve
POST /v1/organizations/spend_limit_increase_requests/{id}/deny
```

The option suits an organization like the school, whose own system already notifies the member. The developer should pass it in the approve path and the deny path alike, because a call made without it keeps the default email. Both are `POST` endpoints, so the Enterprise Admin API key needs the `write:spend_limits` scope.